To predict what the frontier model will add to the bill in a Claude pairing, ask what job it does. When its job is to supply a plan or a correction on request, spend rises each time the smaller working model gets stuck; that is the advisor role. When its job is to plan the task, dispatch the parts, and synthesize the results, spend rises with the difficulty of coordinating those parts; that is the orchestrator role.